**Q: Valid effort levels for Sonnet 5.5? And what do I get if I leave it out?**

Claude Sonnet 5.5 (`claude-sonnet-5-5`) accepts five values for `effort`: `low`, `medium`, `high`, `xhigh` and `max`. The default is `high`, so that is what applies when you don't set one.

Effort controls how hard the model thinks when adaptive thinking is on, and it is passed inside `output_config` in a Messages API request. In the Anthropic Python SDK, the two arguments sit side by side in `client.messages.create`:

```python
thinking={"type": "adaptive"},
output_config={"effort": "xhigh"},
```

Keep in mind that at lower effort, adaptive thinking may skip thinking entirely on easy requests.